An IT administrator at a logistics firm has GitLab groups for the warehouse software, the billing system and the website. He plans to connect Claude to all three, and he wonders whether he needs a separate credential for each.

The GitLab connector in Claude Tag holds a single access token, so the identity behind that token decides what Claude reaches. The recommended choice is a personal access token from a dedicated GitLab service account, meaning an account created for Claude. One identity then covers every group that the service account is added to, so he adds it to all three groups and pastes its token into the connector. Project access tokens and group access tokens also work, but they suit a team that needs only a single project or a single group.